Reviewing proxy logs, an operations analyst notices that every desktop calls `api.anthropic.com` about six times an hour, although the company has set every key that disables connections to Anthropic. He suspects the settings failed.

The settings are not at fault. These devices run Claude Desktop on third-party (3P) and receive their configuration from the Enterprise Admin Console, and such an app still connects to Anthropic with all of those keys set:

- It contacts `api.anthropic.com` at every launch and at each configuration check, every 10 minutes by default, to download its configuration.
- It contacts `claude.ai` when the user signs in, and sign-in involves other hosts as well.
- In Claude Desktop 20.10192.0 or later, it requests the model catalog, which labels the model picker, from `downloads.claude.ai`. The console has no key to turn this off.

The analyst can record these as expected traffic for a console-managed deployment.